Testing a board-game rules referee has so far meant the founder asking it a few questions by hand. Now the way it shortens long chats is changing so that Claude Fable 5.1 keeps its reasoning, and the rulings might shift.

Preserved thinking on the Claude API invalidates `thinking` blocks after an edited turn, and some fixes for that affect model behavior. When no eval exists, a minimal one has three parts:

1. A frozen set of 20-30 real conversations from the captured traffic.
2. A per-conversation judgment, whichever is cheapest for the workload: golden outputs to diff against, a short rubric, or an automated checker.
3. A runner that replays one configuration at a time and reports pass rate next to break share, the share of conversations with a break.

The eval covers three arms, approved together as one budget.